Ingrid compares two plugins with identical files, one stored long ago and one uploaded this week, and finds different risk ratings. She suspects her audit script has a bug.

The script may be fine. In the Plugins API, which only Claude Enterprise organizations can use, the `reach` field (`remote`, `privileged`, `contained` or `null`) is normally worked out when a version is stored, under the rules of that time. An older version can therefore show:

- `null`
- `contained`, where the same files stored today would be `privileged`, `remote` or `null`
- `privileged`, where the same files stored today would be `contained` or `remote`

The difference runs in both directions, so an old rating may be milder or stricter than a new one. Ingrid's audit should not read `contained` on an older version as proof that today's rules would agree.